**Ticket 2 in the "Basic workflows" routing output**

Ticket 2 in the sample output of the Claude Cookbook recipe "Basic workflows" (December 19, 2024) was titled "Unexpected charge on my card". The customer saw a $49.99 charge while expecting the $29.99 plan. The recipe's Python routing example, which chooses among billing, technical, account and product prompts, sent it to "billing" in the published run. Its printed analysis noted: "While it touches on account plans, the core issue is about charges and payment processing." The example is a sample implementation and not production code.